A 700k-word document collection is smaller than the approximately 750k words that older Claude models fit in 1M tokens, yet it exceeds what 1M tokens holds now. The present estimate is roughly 555k words, or 2.5M Unicode characters, per 1M tokens. The difference comes from the current tokenizer, which Anthropic introduced with Claude Opus 4.7.